**How can I tell from the way it was set up whether I have the old or the new Claude Science?**

Think back to how it reached you. If you downloaded a separate app called Claude Science, or ran its install command on Linux, you have the old Claude Science desktop app, which is now closed. If you added Claude Science to Claude, or your organization added it, and you use it on claude.ai or in the Claude desktop app, you have the current Claude Science. The distinction is between installing a program of its own and adding something to Claude. The on-screen label doesn't help, since both versions are called Claude Science.